`videoOption`, `audioOption` and `autoLoadMutliStream` are members of `ZoomVideoSDKSessionContext` that the video-sdk/linux skill of the Zoom plugin (anthropics/knowledge-work-plugins) uses for media options at join time in the Zoom Video SDK for Linux. The skill sets `videoOption.localVideoOn` to `true`, `audioOption.connect` to `true`, `audioOption.mute` to `false` and `autoLoadMutliStream` to `true`. Note the spelling of that last field: the skill's code writes "Mutli", not "Multi".

```cpp
session_context.autoLoadMutliStream = true;
session_context.videoOption.localVideoOn = true;
session_context.audioOption.connect = true;
session_context.audioOption.mute = false;
```